**The thinking block prefix check on Claude Fable 5.1**

The prefix check is how the API confirms, on Claude Fable 5.1, that nothing before a replayed thinking block has changed. It covers `system`, `tools`, and earlier messages. If any of them changed, replaying the block returns a 400 error for accounts that are new on or after August 31, 2026. On Claude Models on Google Cloud (Google managed) and on Amazon Bedrock, whether an account counts as new goes by its first use of any Claude model on that platform.